**Which Claude Managed Agents release to remove last on EKS**

Several Claude Managed Agents environments can share an EKS cluster, each a separate release of the `cma-sandboxes` chart, while their sandboxes all run under one cluster-wide RuntimeClass. The release that created that RuntimeClass must go last, because uninstalling it deletes the RuntimeClass. For any release, `helm uninstall` also removes the dispatcher, the network policies, and the cluster-wide binding through which the dispatcher asks who a sandbox's token belongs to. Delete a release's sandboxes before uninstalling it, since those policies confine them.